**How do I stop the photos and videos on my site from being picked up by Claude's web search?**

Block the media files with robots.txt rules. Anthropic's search partners only index images and videos that their bots are allowed to crawl, so a robots.txt rule that disallows crawling of those files prevents the partners from accessing them. This method is listed for images and video specifically. To keep other kinds of content out of Claude outputs that use web search, use one of the options that apply to all content types, such as removing the content, password-protecting it, or adding the noindex robots meta tag.